A developer choosing a Claude API model for everyday work, or for a complex agentic coding project, should begin with the recommended default: Claude Opus 5.6, requested as `claude-opus-5-6`. When a job ranks among the hardest long-running agentic or research tasks, there is a step up that costs twice the Opus 5.6 price. That model is Claude Fable 5.2, and its ID is `claude-fable-5-2`.